**`apiKeyHelper` for CI and automation**

`apiKeyHelper` lets you give Claude Code a script that fetches a key at startup. Configure one for CI or other automation where interactive login is not possible. It is one of the fixes for the `Not logged in · Please run /login` error, which means the session has no valid credential available.